**Asking business questions across channels in plain language**

Someone who wants to analyze real-time business data across every channel, and to do it by asking questions in everyday wording, can connect Claude to Triple Whale. The connection comes from a plugin in the Claude marketplace on claude.com, where it appears under the name Triple Whale with an "Add to Claude" link.